**Code review question, Anthropic Python SDK: a pull request closes the object returned by `with_middleware()` once the call finishes. Approve or reject?**

Ask for that line to be removed. `client.with_middleware()` adds middleware to a request without changing the client, and it does so by returning a copy of the client. The copy doesn't have an HTTP client of its own; it shares the one belonging to the original client. For that reason, the copy must not be closed. Chaining the request directly onto the copy leaves nothing to close (`timing_middleware` here is a middleware function defined elsewhere):

```python
message = client.with_middleware(timing_middleware).messages.create(
    model="claude-opus-5-6",
    max_tokens=1024,
    messages=[{"role": "user", "content": "Hello, Claude"}],
)
```